An amateur astronomer has a small local program that speaks Model Context Protocol (MCP) and exposes her observing log. She has installed `@anthropic-ai/sdk` and is searching it for the function that opens the connection to that program.

The connection comes from a separate package, `@modelcontextprotocol/sdk`. The Anthropic TypeScript SDK's MCP helpers, in `@anthropic-ai/sdk/helpers/beta/mcp`, convert data that an MCP `Client` has fetched into Claude API types. Create a transport, create the client, and connect the two:

```typescript
import { Client } from "@modelcontextprotocol/sdk/client/index.js";
import { StdioClientTransport } from "@modelcontextprotocol/sdk/client/stdio.js";

const transport = new StdioClientTransport({ command: "mcp-server", args: [] });
const mcpClient = new Client({ name: "my-client", version: "1.0.0" });
await mcpClient.connect(transport);
```

Once connected, `mcpClient` supplies the helpers' input. `getPrompt()` returns messages for `mcpMessages()`, `listTools()` returns tools for `mcpTools()`, and `readResource()` returns a resource for `mcpResourceToContent()` or `mcpResourceToFile()`.